Claude Opus 4.6, Claude Opus 4.5, Claude Sonnet 4.6 and Claude Haiku 4.5 have beta status for thinking titles on the Amazon Bedrock `bedrock-runtime` endpoint, with a caveat. Thinking titles are Messages API status lines streamed during reasoning, and they depend on the `thinking-display-titles-2026-12-01` beta header. On this endpoint, Claude 4.6 and earlier models might answer that header with a 400 error. When that happens, remove the header and pick a `thinking.display` value other than `"titles"`.